**Worked example: following up on a recording with the Plaud plugin for Claude**

Suppose a user has recorded a planning meeting with Plaud and wants to send the attendees a follow-up message. The Plaud plugin, which appears in the Claude marketplace at claude.com/marketplace/plugins/plaud, suits this job because it connects a user's Plaud AI voice recordings to Claude for searching them and extracting insights.

According to the plugin's marketplace listing, everything is done through natural conversation, so each step below is an ordinary request typed to Claude. The wording of the requests is illustrative.

1. **Find the recording.** The user browses the recording library by asking, "Show me my Plaud recordings."
2. **Read what was said.** Reading transcripts is one of the listed uses, so the next request is, "Open the transcript of the planning meeting."
3. **Get the short version.** The user asks for an AI summary of the same recording.
4. **Pull out the tasks.** A request such as "List the action items from this meeting" uses the plugin's listed ability to extract action items.
5. **Write the message.** The last request is, "Draft a follow-up email to the attendees."

These five steps cover every activity that the listing names for the plugin: library browsing, transcript reading, AI summaries, action item extraction and follow-up email drafting.

Behind the conversation, the Plaud plugin supplies Claude with tools, which are named operations that Claude can use. There are five, and their exact names are `get_transcript`, `get_note`, `get_file`, `list_files` and `get_current_user`.